**Q: I've run plenty of deals. What will the corporate-legal plugin's material-contract-schedule skill leave to me and the purchase agreement?**

The `material-contract-schedule` skill in anthropics/claude-for-legal builds the material contracts disclosure schedule from diligence findings, and it states three limits on its role.

First, it does not decide the materiality definition. That definition is in the purchase agreement.

Second, it does not obtain consents. It tracks which consents are needed.

Third, it does not draft the rep, the purchase agreement's representation along the lines of "Schedule 3.X lists all Material Contracts." It populates the schedule that the rep references.